Compaction on demand (beta, Claude API) lets kept turns retain their thinking on Claude models with preserved thinking, provided certain conditions are met. Kept turns are the ones left unsummarized. Those conditions concern you only if you send thinking blocks back and you also keep recent turns or compact in the background. A summarizer of your own offers no equivalent: thinking in its kept turns fails the prefix check.